`display: "summarized"`, a field of the `thinking` parameter in the Claude Messages API, requests a summary of Claude's reasoning. Many models leave that summary out unless asked: `"omitted"`, which sends no thinking text, is the default on Claude 4.7 and later models and Claude Mythos Preview. A streaming request to one of those models that needs reasoning text sets the field explicitly, as in this Python SDK argument:

```python
thinking={"type": "adaptive", "display": "summarized"}
```